An unfamiliar ID starting with `svac_` turns up among the heaviest Claude consumers at an event-planning company. The developer compares it with the service accounts the team has created and finds no match.

The company runs Claude Managed Agents sessions, which can explain the ID. In the Usage and Cost Analytics API, token usage from some Managed Agents sessions is attributed to a service account that Anthropic manages, with an ID of the form `svac_...`. It appears in the `actor` dimension, the field for whoever a request is attributed to. The account isn't listed alongside the service accounts that an organization creates, so the failed lookup is expected.

These rows have `api_key_id` set to `null`, so a per-key breakdown won't assign them to any key. Grouping with `group_by[]=actor` surfaces them. The API is in beta and takes the `anthropic-beta: analytics-usage-cost-2026-08-24` header.